AI vulnerability scanning is the practice Anthropic singles out within "Find bugs before you ship them," the third recommendation of its article "Preparing your security program for AI-accelerated offense." If an organization implements only one thing from that recommendation, Anthropic says, it should be this. The idea is to scan your own code and systems with the same kind of model an attacker would use, before the attacker does. Anthropic says it can be done with a large language model today and requires an isolated agent, a verification step to filter noise, and a path into the existing triage process.